Semantic search and lexical search are the two halves of a hybrid search in a RAG (retrieval-augmented generation) pipeline, and each has its own job. Semantic search uses embeddings to find content that is conceptually related to the question. Lexical search uses classic text search to find exact keyword matches. The Claude Academy course "Claude with Amazon Bedrock" runs both in parallel and merges their results.